A password such as `it's-secret` needs escaping before a self-hosted Claude Managed Agents server on Docker Compose can use it for SMTP sign-in. The whole value is wrapped in single quotes, and the quote within it becomes `\'`. A password that ends in a backslash, or has a backslash directly before a single quote, can't be used. The finished line goes in `.env` as `CMA_MAIL__PASSWORD`:

```text
CMA_MAIL__PASSWORD='it\'s-secret'
```